Text arriving on screen is not proof that a request was answered. A Claude API stream with server-side fallback, the beta (header `server-side-fallback-2026-07-01`) that retries refusals on a second model in the same call, can deliver text and still end in a refusal, in which case that text should be dropped. The signal is the stop reason `refusal` on the `message_delta` event, available in the Python SDK as `event.delta.stop_reason`. Here `stream` is the streamed response:

```python
text = ""
for event in stream:
    if event.type == "content_block_delta" and event.delta.type == "text_delta":
        text += event.delta.text
    elif event.type == "message_delta" and event.delta.stop_reason == "refusal":
        text = ""
```